**Why tunnel credentials remain after a Helm uninstall**

An operator who uninstalls an MCP Tunnels (private beta) release with `helm uninstall mcp-tunnel -n mcp-tunnel` will still find the credentials Secret in the cluster. Its creator was the setup Job, not Helm, so the uninstall leaves it in place. Deleting it takes its own command:

```shell
kubectl delete secret mcp-tunnel -n mcp-tunnel
```

Docker Compose deployments also split the work in two: `docker compose down` halts the deployment, and the credentials kept in the `tunnel-data` directory are removed with `sudo rm -rf tunnel-data`. That deletion is the final step of decommissioning a tunnel.